**Same variable, whichever poller claimed the work**

Switching from the `ant` CLI's `--on-work` script to an SDK poller in Python, TypeScript, or Go does not change how a session's credential can reach the sandbox in self-hosted Claude Managed Agents (beta). In both setups the launcher can place the claimed work item's secret in the sandbox's environment, where the worker picks it up. The variable to set is `ANTHROPIC_WORK_SECRET`. Since anything the agent executes is able to read the worker's environment, give each sandbox only its own session's value and keep that value out of log output.